`stop_details.type` and `stop_reason.type` are the two fields on the `session.status_idle` event that reveal a refused turn in Claude Managed Agents. Treat the turn as refused if either field is `"refusal"`; they don't both need to match. A refused turn is one whose response a safety classifier stopped, after which the session goes idle. Streaming refusals for Managed Agents are in beta on the Claude API and Claude Platform on AWS and cover all models.